Each feature area of the Zoom Video SDK for Windows is reached through its own getter. Custom signaling uses the command channel from `getCmdChannel()`, and cloud recording uses `getRecordingHelper()`. User management starts at `getUserHelper()`, chat messaging at `getChatHelper()` and screen sharing at `getShareHelper()`. Control of mic and speaker comes from `getAudioHelper()`, while camera and video control comes from `getVideoHelper()`. The Windows API reference in the Zoom plugin of Anthropic's knowledge-work-plugins repository places all seven getters on the `IZoomVideoSDK` object.

```
getVideoHelper()     → IZoomVideoSDKVideoHelper*
getAudioHelper()     → IZoomVideoSDKAudioHelper*
getShareHelper()     → IZoomVideoSDKShareHelper*
getChatHelper()      → IZoomVideoSDKChatHelper*
getUserHelper()      → IZoomVideoSDKUserHelper*
getRecordingHelper() → IZoomVideoSDKRecordingHelper*
getCmdChannel()      → IZoomVideoSDKCmdChannel*
```